`converse_stream` is the function for calling Claude through Amazon Bedrock with streaming. It sends text back in pieces while the model is still generating it, instead of holding everything until the reply is finished. The function exists because a complete response can take 10-30 seconds to arrive, while people typing into a chat interface expect to see output begin immediately. In Python the call looks like this, where `client` is the Bedrock client, `messages` is the conversation and `model_id` identifies the Claude model:

```python
response = client.converse_stream(messages=messages, modelId=model_id)
```